**Q: Steps to set up Activity Feed auditing for Claude Desktop admin changes? And which key scope?**

The Activity Feed belongs to the Compliance API, and the Primary Owner sets it up for a Claude Desktop 3P deployment:

1. Switch to the deployment's organization and open **Organization settings > API** at https://claude.ai/admin-settings/api-access.
2. Turn on the **Compliance API** switch.
3. Create a key with the `read:compliance_activities` scope.

Check one thing before step 2. The switch starts Compliance API recording in all organizations under the same parent organization, so look at what it captures in your other organizations first. The feed then records activity such as Claude sign-ins, member role changes, and saves of the Claude Desktop configuration and permission policies.